**Tanium Atlas: what is it, and what does it do?**

Tanium Atlas is Tanium's AI-powered intelligence layer. According to the Claude Marketplace listing for Tanium Cloud, Tanium's endpoint security and management product, Atlas puts Tanium's visibility and control over endpoints in the hands of one operator. That operator writes natural-language prompts and, the listing says, can control millions of devices in seconds. The work spans three areas: endpoint management, exposure management and security operations. In the listing's words, Atlas "gives one person the data, guidance, and reach that once took an entire team."